**Once a Claude Managed Agents run acts on an external system, that rules out an outcome, right?**

Not necessarily. What matters is whether the session or scheduled run produces an artifact. In the Managed Agents beta the kickoff works out as follows:

- The work is changing records in outside systems, such as filing, escalating or closing tickets: start with `user.message`.
- The work yields a report, a dataset or a PR: keep an outcome and start with `user.define_outcome`, the event that sets the task and grading rubric. Emailing or posting the artifact afterward doesn't change this.
- The run changes records and also produces an artifact: the artifact decides, so it keeps the outcome.

A run that builds a dataset and posts it, for instance, still starts with an outcome.